The customer integration example in the Zoom plugin's Cobrowse SDK skill describes the order of work for the customer side of a cobrowse integration. According to that example, the customer-side code should initialize the SDK first, fetch a token generated on the server second, and start a session third. The Zoom plugin is a partner-built Claude plugin for planning, building and debugging Zoom integrations, kept in Anthropic's knowledge-work-plugins repository on GitHub. The example file is `partner-built/zoom-plugin/skills/cobrowse-sdk/examples/customer-integration.md`, and it points readers to a Get Started guide and the official API reference.